**Candidate lookups in Breezy HR MCP**

*Question:* I'm new to this. I figured the Breezy HR MCP plugin gives Claude a single tool for fetching everything about an applicant. Is that how it's set up?

*Answer:* No, candidate retrieval is spread across several tools. The Claude marketplace listing for Breezy HR MCP, which connects Claude to your Breezy Hire instance, names eleven of them:

```
get_candidate
get_candidate_assessments
get_candidate_background_checks
get_candidate_conversation
get_candidate_custom_attributes
get_candidate_custom_fields
get_candidate_documents
get_candidate_meta
get_candidate_questionnaires
get_candidate_resume
get_candidate_stream
```

Alongside `get_candidate`, ten tools are named for a particular kind of candidate data, including assessments, background checks, documents, questionnaires and the resume. Custom attributes and custom fields each have a separate tool. You work with this data by asking Claude in natural language.